**The `tunnel-client` service log on Docker Compose**

`tunnel-client` is the Docker Compose service name of the tunnel client in a Claude Enterprise MCP tunnel stack, and its log is what you search to verify the connection after setting up a forward proxy. Run this in the deployment directory:

```bash
docker compose logs tunnel-client | grep -E "relay authenticated|at capacity"
```

Expect `relay authenticated` lines, which show that Anthropic accepted the connect token, listing your route names. An `at capacity` line must not be in the output.